Data Quality Flags is section 2 of the analyst handoff template used by the prospect-intake skill in Anthropic's Claude for Financial Advisors plugin. It is a three-column table naming the account or line item, the flag and a note with detail. Four flag types are listed: illegible/partial scan, missing cost basis, stale statement date and duplicate account.

```
| Account/Line Item | Flag | Note |
|---|---|---|
| [account or holding] | [illegible/partial scan · missing cost basis · stale statement date · duplicate account] | [detail] |
```